**Q: I've written the little dictionary for Claude's web search tool. Where does it go, and do I need logic in my app to work out which questions deserve a search?**

The dictionary, called the tool's schema, goes into the `tools` array of your Claude API call. In Python:

```python
web_search_schema = {
    "type": "web_search_20250305",
    "name": "web_search",
    "max_uses": 5
}

tools = [web_search_schema]
```

Routing logic on your side isn't needed. With the schema included, Claude automatically decides when a web search would help answer the user's question. The one step outside your code is organizational: the Web Search tool must be enabled in the settings console (https://platform.claude.com/settings/capabilities) before you can use it.